**Planning a live wallboard of this month's Claude Code activity, fed by one call to the Claude Code Analytics API. Any catches?**

There are two. First, one request can't return a month. The Claude Code Analytics API aggregates by day and returns metrics only for the single day named in `starting_at`, so `starting_at=2025-09-08` covers September 8, 2025 and nothing after it. A monthly view means separate requests for each date. Second, the numbers aren't live. Metrics become available with a delay of up to 1 hour, and that lag is there for consistency. Your wallboard can trail the most recent Claude Code activity by as much as an hour.